**Picking a timeout for code that relies on message threads**

*I'm on the message threads beta of the Claude Messages API and want a cutoff after which my code stops counting on a thread. Is one hour safe?*

No, use 5 minutes. A message thread lets the API keep a conversation so that later requests send only new messages, and two separate limits apply to it:

- **Expected lifetime:** plan on expiry 5 minutes after the last response that the API stored.
- **Deletion deadline:** the API deletes every thread no more than 1 hour after its last use.

The hour is an upper bound on deletion, not a promise of availability. Threads are also best-effort, so even the 5-minute figure is a planning number. Keep the whole conversation in your application so that losing a thread doesn't lose the chat.